Oluwaseun needs to read the process counters for a Claude Code runner, but his fleet mixes older and newer Linux hosts, and a path copied from one machine doesn't exist on the next.

For a runner in a Claude Code self-hosted environment, in public beta on Team and Enterprise plans, the kernel tells him the path. Working on the host rather than inside the container, he finds the runner's process ID, for example with `ps`, and reads that process's cgroup file:

```bash
cat /proc/<pid>/cgroup
```

The output reveals which cgroup version the host uses. When a line contains `:pids:`, it is cgroup v1, and the directory is `/sys/fs/cgroup/pids` plus the text that follows `:pids:`. When the only line begins with `0::`, it is cgroup v2, and the directory is `/sys/fs/cgroup` plus the text that follows `0::`.